Each time the school district's plugins are ready, Deshawn copies a long commit hash from the git host and pastes it into his configuration by hand. In Claude Desktop 20.24353.0 or later on 3P, the in-app configuration window can do this step for a git plugin marketplace, which is a repository holding a catalog of Claude plugins.

Deshawn turns off the marketplace's **Sync automatically** switch. The window then sets `ref` to the newest commit, which pins the marketplace so that devices get exactly that version. Turning the switch on again removes the pin.

The effect can seem backwards. Some marketplaces, such as a public repository on `github.com`, need a pin before their plugins install automatically. For those, switching **Sync automatically** off starts automatic installs, and switching it on stops them.